A ski-rental shop's developer is about to tick "all schema failures covered" on a release checklist after one forced-failure run against the Claude API. The run used structured outputs, a model later than Claude 5.5, and this test-only schema:

```json
{"type": "object", "properties": {"next": {"$ref": "#"}}, "required": ["next"], "additionalProperties": false}
```

It ends with `stop_reason: "schema_enforcement_failed"` because matching JSON cannot exist: each object must contain another object, without end. The checkbox overstates what was exercised, though. In this test `content` comes back empty or with thinking only, and streaming makes no difference. Two real situations therefore stay untested: JSON that breaks off partway, and strict tool calls (calls to tools marked `strict: true`). Those paths need separate coverage. The run is also billed like any other request, which matters if the team schedules it on every build.